Every segment of a multi-segment video picks a different voice unless the later segments are given the first one's audio, the `quickdesign` skill for Claude says of its default model, `seedance-2.0-r2v`. The remedy depends on order. Segment 1 has to be rendered before the others, and its audio is pulled out as an mp3 using `ffmpeg -vn -acodec libmp3lame`. Segments 2 through N then receive that file through the `--reference-audio` flag of the `quickdesign` CLI.